# Worked Example: Budgeting for the Claude for Nonprofits Team Plan

Two hypothetical organizations each want 10 seats on the Team plan of Claude for Nonprofits, Anthropic's program for nonprofit organizations. Ten seats fits the plan, which has a minimum of 2 seats and a maximum of 150.

**Organization A: an independent Rural Health Clinic.** Certain mission-based healthcare providers are eligible for nonprofit pricing. Anthropic's list includes Rural Health Clinics alongside independent Critical Access Hospitals, Rural Emergency Hospitals and Federally Qualified Health Centers. Suppose this clinic is not based in a low- or middle-income country. Its rate is "Nonprofit standard", $8 per user per month:

10 users × $8 = $80 per month

**Organization B: a nonprofit based in a low- or middle-income country.** The "Nonprofit access" rate exists for such nonprofits and is $3 per user per month:

10 users × $3 = $30 per month

**Conditions on both totals.** Neither figure includes applicable tax. Usage limits apply, and both prices and plans are subject to change at Anthropic's discretion.

**What the money buys.** The Team plan includes Claude and the coding tool Claude Code, with the Claude for Nonprofits skills pre-installed and nonprofit plugins available. Staff can create files such as docs, slides, spreadsheets and PDFs. The plan also provides single sign-on (SSO) and domain capture, central billing and administration, and nonprofit guides and docs.